Priya, a product designer at a bike-rental company, has a clickable mockup of the "My bookings" page. It shows only the happy path, with three bookings in a tidy list. She starts copying screens by hand to show what a new customer with no bookings would see.

In Claude Design, where Claude builds prototypes as screens on artboards, a larger change like this is made by asking in the conversation. Hand edits and comments suit small changes, such as retyping text or changing one element. A new state or another alternative is a job for the conversation. Priya can type:

"Show how this page handles the empty state, the error state and a loading state. Put each on its own artboard next to the current one."

With each state on its own artboard beside the original, she can compare them side by side.